# YELLOW and RED in `/review-contract`: a comparison

The Legal plugin in Anthropic's knowledge-work-plugins repository includes `/review-contract`, a skill that has Claude check a contract against an organization's playbook. The playbook records the organization's standard positions, acceptable ranges and escalation triggers. Each deviation is rated GREEN, YELLOW or RED. GREEN clauses are only noted for awareness, so the work lies in the other two ratings.

| | YELLOW (Negotiate) | RED (Escalate) |
|---|---|---|
| When it applies | The clause is outside the standard position but inside a negotiable range. | The clause is outside the acceptable range, triggers a defined escalation criterion, or poses material risk. |
| What it requires | Attention and likely negotiation, but not escalation. | Senior counsel review, outside counsel involvement, or business decision-maker sign-off. |
| Language Claude supplies | Specific redline wording that returns the term to the standard position. | Market-standard alternative language, with a description of the standard market position. |
| Impact Claude estimates | The business impact of accepting as-is versus negotiating. | The business impact and potential exposure. |
| Other content | A fallback position in case the counterparty pushes back. | The specific risk that makes it a RED flag, and a recommended escalation path. |

A YELLOW term is one that is common in the market but that the organization does not prefer. Claude's output for it equips the reviewer to negotiate: proposed wording, a second position, and a view of what acceptance would mean for the business.

Any one of the three RED conditions is enough for that rating. Because a RED clause needs review or sign-off from others, Claude is told to explain the risk, estimate the exposure and recommend how to escalate.

The skill assists with legal workflows and does not provide legal advice. Qualified legal professionals should review its analysis before anyone relies on it.